**Making Claude ask first**

An admin may want Claude to request permission before it calls a connector or touches a computer that a member linked through the desktop app. In Claude Enterprise's unified Claude experience (Chat and Cowork unified), that result comes from switching off three approval modes: Always allow, Automatically approve, and Skip all approvals. One category stays outside the prompts, since shell commands and file work within the Anthropic-managed cloud sandbox proceed without asking.